Picture a handler that crashes on one Claude Managed Agents webhook event and returns `204` for the next. That success, like any `2xx` reply, starts the failure clock over, and the endpoint stays enabled. Only an unbroken stretch of failed deliveries lasting long enough shuts it down, because Anthropic measures elapsed time and does not tally failures. Unlike the two immediate triggers (a `3xx` response and a non-public IP), this one is recorded as `auto-disabled after sustained delivery failures` in `disabled_reason`.